Two contributors to anthropic-sdk-python are editing files that the code generator produces. One is adding a long new method and worries about its size. The other is altering a single parameter of an existing generated method and assumes so small an edit is safe. The risk runs the other way.

Edits to generated files in this repository survive regeneration, because new generator output is merged with them, but that merge can conflict. Where the lines go matters, not how many there are. Changing lines the generator writes, such as a method's parameters or the way it builds the request, is likely to conflict the next time the OpenAPI spec changes. Adding one's own lines, such as a new method or a block inside a method body, is usually fine, even when the addition is large.